When safeguards block the summary that beta threshold compaction (`compact_20260112`, Claude Messages API) tries to write, a request with `pause_after_compaction` enabled pauses anyway. No summary comes back in the `compaction` block, so the application continues with its original messages intact. The message's stop reason in this case is `refusal`. Any policy category that applies is reported in `stop_details`, spelled `StopDetails` in the C# and Go SDKs and `stopDetails` in the Java and PHP SDKs.